No restocking list reached the vending route drivers on Tuesday morning. The developer looked for the overnight agent run that should have produced it and found nothing to inspect: the timed job had never begun.

Claude Managed Agents (beta) has webhooks for scheduled runs that fail to start a session. He subscribes to both of these:

- `deployment_run.failed`
- `deployment.paused`

They cover a case separate from the session webhooks, such as `session.status_terminated`, which report on sessions that go idle, reach a budget or terminate. With the two deployment webhooks routed to his on-call channel, he hears about a failed start before the drivers load their vans. His endpoint should verify the signature on each delivery.